**Git status snapshot missing in a Claude Code cloud session**

*My settings have `includeGitInstructions` set to `true`, so a cloud session should start with the git snapshot just like my terminal does, right?*

No. Claude Code cloud sessions never include the git status snapshot, whatever value that key has. The snapshot is the block of repository context read when a conversation starts: current branch, main branch, your git `user.name`, `git status` output, and recent commits.

In general, `includeGitInstructions: true`, which is also the default, makes Claude Code provide both the snapshot and its built-in instructions for writing commits and pull requests. Cloud sessions are an exception for the snapshot. Your configuration isn't broken, and writing `true` explicitly in a user, project, local or managed settings file won't bring the snapshot into a cloud session.